**Two tag keys, 12 values each: why the 400?**

*I remember a cap of 20 values on tag filters, and neither of my keys gets near it. The Usage and Cost Analytics API still rejects the call.*

That cap counts the whole request, not each key. Filtering by more than 20 project tag values in total returns a `400` error, and your two lists add up to 24. Send fewer values in each request so that none goes above 20.

Should the error remain after you trim the filter, read its message. A request that breaks a limit on grouping by project or project tag also returns `400`, and the message states the limit, so you can change the request to fit it. Both rules belong to the beta for reports by project and project tag (header `analytics-usage-cost-2026-08-24`).